**A colleague says that if agent tools must run on our hardware, we have to self-host the entire Claude Managed Agents stack. True?**

Your colleague is overshooting. Tool execution on your infrastructure is what self-hosted sandboxes provide: you host the workspaces where tools run, and Anthropic keeps running the service (the API, agent loop, and storage).

Full self-hosted Claude Managed Agents is meant for either of two other needs. One is that you must store agents, sessions, and session history yourself. The other is that model calls must go to an inference provider you pick: Amazon Bedrock, Claude Models on Google Cloud (Google managed), Microsoft Foundry, or your own model gateway. If neither applies, self-hosted sandboxes are the option to use.